For a recurring review of recent Claude Code releases, together with advice on getting the most out of the tool, Anthropic offers a webinar hosted by the team behind the product. Anthropic bills it as a monthly look at what that team has shipped, and it is available on demand. The webinar's full title is "What We Shipped: Feature Updates, Tips, and Live Q&A with the Claude Code Team."